`setPlatformCollectionStatus` is the mutation that the tres-settings-management skill, in the TRES Finance plugin for Claude Code, says to use for simply enabling or disabling platforms, rather than `setPlatformSettings`. It takes a `platformCollectionStatuses` list, supports bulk operations with multiple platforms in one call, and returns `success`.

```graphql
mutation {
  setPlatformCollectionStatus(
    platformCollectionStatuses: [
      { platform: ARBITRUM, enabled: true }
      { platform: POLYGON, enabled: false }
    ]
  ) {
    success
  }
}
```